A junior developer starts his first on-call rotation next week and wonders what order to check things in when the build pipeline misbehaves.

INC-2001, a fictional test fixture in Anthropic's On-Call Kit, models one CI triage sequence. The responder in the made-up thread first guesses runner capacity and rules it out with a metric, since `runner.available` is flat. She then scopes the problem by comparing the failure rate by pipeline over 6 hours against the previous day:

```
sum(ci.test.failures) by (pipeline)
```

Next comes a timeline check of the releases feed and merges to `ci/` paths in the last 2 hours. She pulls one full failure log from the log store and reads it, rather than relying only on the summary. After that she names the root cause, an over-matching skip-filter config, and the filter change is reverted. The incident is resolved once metrics are back to baseline.